`/design-handoff` and `/research-synthesis` are two skills that ship with the Design plugin for Claude. The first, `/design-handoff`, generates developer handoff specs from a design. The second, `/research-synthesis`, takes user research and synthesizes it into themes, insights and recommendations. A plugin skill like these is a starting point that a user can customize with their own practices.